Claude's iOS and Android apps each have a version from which chat search stops sending typed terms in the request URL. For Claude for iOS that version is 1.260916, and for Claude for Android it is 1.261123. The numbers matter to a Claude Enterprise organization that uses a customer-managed encryption key (CMEK), because terms in a request URL might be recorded in logs outside that key. These versions address chat search only. Search boxes that look up items by name, including the search panel in the mobile side menu, still send terms in the URL.